**Internal use** and **Customer use** are the two answers about use in the Verification Portal. Before you accept the Enterprise Frontier Safeguards terms (beta, Claude Platform), the portal can ask how your company uses the organization and those linked to it, and whether each processes protected health information (PHI). Internal use means only your team uses Claude, such as for coding help. Customer use means people outside your business use your product or service, even if it's free or end users cannot prompt the model.